**Q: I've built agents for a while, but video is new to me. What's a workable way for Claude to check how the finished video actually looks?**

Use FFmpeg to pull still images out of it. The system prompt of a Claude video creation agent can tell Claude to extract screenshots from the video at regular intervals, which gives it something to inspect visually. Pair that with an instruction to compare what was generated against the original requirements. For example:

```
Use FFmpeg to extract screenshots from the video at regular intervals to visually inspect the output.
Compare the generated content against the original requirements.
```

The screenshots let Claude check that visual elements appear as expected, and the comparison ties that check back to what was requested.